**`claude_meetings`**

`claude_meetings` is a value of `BetaAnalyticsUsageCostProductFilter` in the Claude platform's beta organization Analytics API. It covers work that Claude Meetings runs for the organization rather than for a user account. Some of that work is reported under `claude_code` instead, including work from before the organization's reports began to show `claude_meetings`. Other Claude Meetings usage, such as Claude using a member's connectors in a meeting, is reported as a member's own usage and does not appear under `claude_meetings`.